A car-wash franchise converts Claude's monthly site reviews into slides with a script that expects identical headings every time. One renamed heading leaves a slide blank, and the developer keeps adding special cases to the script.

A strict output template inside an Agent Skill addresses the cause. On Claude Platform, a Skill is a `SKILL.md` file of instructions that Claude reads when relevant. For strict requirements, such as API responses or data formats, the template opens with firm wording and spells out what each part must hold:

````markdown
ALWAYS use this exact template structure:

```markdown
# [Analysis Title]

## Executive summary
[One-paragraph overview of key findings]

## Key findings
- Finding 1 with supporting data
- Finding 2 with supporting data
- Finding 3 with supporting data

## Recommendations
1. Specific actionable recommendation
2. Specific actionable recommendation
```
````

This firmness fits output that a program consumes. When adaptation is useful, a looser default format is the better choice.